**`cache_creation_input_tokens` and `cache_read_input_tokens`**

`cache_creation_input_tokens` and `cache_read_input_tokens` are two fields in the Claude Agent SDK usage object that report prompt caching activity. The first counts tokens used to create new cache entries, which cost more than standard input tokens. The second counts tokens read from existing cache entries, which are charged at a reduced rate. Track both apart from `input_tokens` to understand what caching saves. In Python, with `message` being a `ResultMessage` whose `usage` is not `None`:

```python
created = message.usage.get("cache_creation_input_tokens", 0)
read = message.usage.get("cache_read_input_tokens", 0)
```